Photo analysis and voice dictation are among the extra features that a Claude for Education user gets by using a Claude mobile app. A device needs Android 8.0 Oreo or later for the Google Play Store download, or iOS 17.0 or later for the App Store download. No separate login is needed for mobile, because the university account used for Claude on the web is the one to sign in with in the app.